**Send the message first, or open the stream first?**

*I'm writing a basic streaming loop for a Claude Managed Agents session with custom tools, in Python. It feels natural to send the user's message and then start listening. Is that the right order?*

Reverse it. Open the event stream first, then send the `user.message` while the stream is live. With the beta methods of the Python SDK, the send goes inside the `with` block and ahead of the `for` loop:

```python
with client.beta.sessions.events.stream(session.id) as stream:
    client.beta.sessions.events.send(
        session_id=session.id,
        events=[{"type": "user.message", "content": [{"type": "text", "text": "Run the tests."}]}],
    )
    for event in stream:
        ...  # handle agent.custom_tool_use and status events
```

The loop body then handles each `agent.custom_tool_use` event, the agent's request for a tool that your client executes, according to its `evaluated_permission` value.